**`stopReason: "toolUse"` and the server's reply in MCP Sampling**

`stopReason: "toolUse"` in a Model Context Protocol (MCP) Sampling result signals that the model wants to use one or more tools. The user message that the server sends in reply MUST contain only tool results and no other content types, so text, image and audio blocks cannot sit beside them:

```json
{
  "role": "user",
  "content": [
    {
      "type": "tool_result",
      "toolUseId": "call_abc123",
      "content": [
        { "type": "text", "text": "Weather in Paris: 18°C, partly cloudy" }
      ]
    }
  ]
}
```

Sampling, through which servers request LLM completions from clients, is deprecated as of protocol version `2026-07-28`.